# Timeline of the Zoom Plugin's Windows Video Bot

The Zoom plugin in anthropics/knowledge-work-plugins includes a complete video bot example for the Zoom Meeting SDK for Windows. The bot joins a meeting with a video file, `Big_Buck_Bunny.mp4`, acting as its virtual camera, meaning custom video that the meeting treats as the participant's camera. Its life runs in this order.

1. **Initialization.** `main()` sets `initParam.strWebDomain = L"https://zoom.us"` and calls `InitSDK(initParam)`.

2. **Authentication request.** The program calls `CreateAuthService(&authService)`, attaches an auth event listener that will trigger `JoinMeeting`, places a JWT in the `jwt_token` field of an `AuthContext`, and calls `authService->SDKAuth(ctx)`.

3. **Message loop.** `main()` enters a Windows message loop built from `GetMessage`, `TranslateMessage` and `DispatchMessage`.

4. **Camera registration.** When the listener triggers `JoinMeeting`, the meeting service is created, and the custom video object is built and registered before any join call:

```cpp
CreateMeetingService(&meetingService);
videoSource = new ZoomSDKVideoSource("Big_Buck_Bunny.mp4");
IZoomSDKVideoSourceHelper* helper = GetRawdataVideoSourceHelper();
helper->setExternalVideoSource(videoSource);
```

5. **Join parameters.** The bot uses the user type `SDK_UT_WITHOUT_LOGIN` and fills the matching `JoinParam4WithoutLogin` structure with a meeting number, password and display name. Video is left on because the virtual camera needs it, while audio is turned off:

```cpp
joinParam.userType = SDK_UT_WITHOUT_LOGIN;
JoinParam4WithoutLogin& params = joinParam.param.withoutloginuserJoin;
params.meetingNumber = 1234567890;
params.psw = L"password";
params.userName = L"Video Bot";
params.isVideoOff = false;  // Video ON to use virtual camera
params.isAudioOff = true;
```

6. **Join.** Only now does the code call `meetingService->Join(joinParam)`.

7. **Cleanup.** After the message loop exits, `CleanUPSDK()` runs and `main()` returns 0.